**Q: My support agent resends the entire chat history every turn. Is prompt caching really worth adding, and where would I put the markers?**

Anthropic measured that situation on the Claude API with tau2-bench retail, a 114-task conversational agent benchmark whose public harness, as shipped, sends the whole conversation uncached on every turn. On Claude Sonnet 5 at the default effort, Anthropic added two cache breakpoints: one on the system prompt and one on the latest message. That is the configuration the `cost-optimize` command had produced in an earlier run. Cost per task dropped from $0.223 USD to $0.062 USD, a 72% saving. Each side of the comparison ran three times on all 114 tasks, with only the breakpoints toggled.